**Judge output format in the Claude Cookbook RAG end-to-end evaluation**

The judge model in the end-to-end evaluation of the Claude Cookbook guide on retrieval augmented generation (published July 2, 2024) compares each Generated Answer, produced by the RAG system, with a Correct Answer, the reference for that question. The recorded run used Claude 3.5 Sonnet as judge. Its reply sits inside `<content>` tags and holds an `<explanation>` followed by a verdict, either `<is_correct>true</is_correct>` or `<is_correct>false</is_correct>`.

```xml
<content>
<explanation>The Generated Answer is correct. ...</explanation>
<is_correct>true</is_correct>
</content>
```